**Getting the date a member finished a Claude Academy course**

The finish date for a Claude Academy course is nested in the enrollment's `status` object, which carries it when the status type is `completed`. The value is an RFC 3339 timestamp, but a completed course can have an unknown date, and then the value is null. This field is `completed_at`. It is returned by List Academy Enrollments (`GET /v1/organizations/academy/enrollments`) in the Claude API, for Claude Enterprise organizations without HIPAA readiness, using an Admin API key scoped `read:academy`.

```json
"status": {
  "type": "completed",
  "completed_at": null
}
```